`session.error` is an event that appears on the stream of a Claude Managed Agents (beta) session. In a session with async tools, it doesn't always take the session out of `running`. Many errors stop the agent but leave its scripts open, and the `running` status is expected for as long as scripts are open. To end those scripts, interrupt the agent.